**Computer use tools and screenshots**

Computer use tools, which let Claude click and type in an interface, automatically return a screenshot after each action. Claude treats these visual snapshots as its view of the environment's new state and uses them to gauge how far it has progressed toward completing the task. For example, a tool call that types text into a browser text box comes back with a screenshot showing that text box. The screenshots are a form of environment inspection, the practice of letting Claude observe the results of what it does.